**The `/claude-api` skill in Claude Code 2.1.326**

`/claude-api` is a skill in Claude Code, Anthropic's agentic coding tool for the terminal, that can build agents. Version 2.1.326 changed its default so that it builds agents on Managed Agents. The default has one stated exception, which is when the user wants to host the agent loop themselves.